A job on another system reports partway, then finishes, and your application passes both pieces of news to Claude Sonnet 5 through the Messages API. Neither `tool_result` block is in the `user` message directly after the call, because that position already held the initial answer with `status: "running"`. In async tools, which select models support, the initial answer is the first result. The interim report (a progress update) and the finished outcome both count as late results, since each comes later for the same call.